**Q: Claude Code is making a bunch of changes under `.claude/` for me and I'm approving each one by hand. Can I say yes once?**

Look at the choices in the prompt itself. `.claude` is a protected path, so permission modes that prompt, such as `default` and `acceptEdits`, ask before writes there. That prompt can offer a session-scoped option, worded according to the folder:

- For the project's `.claude/` folder: **Yes, and allow Claude to edit files in this project's .claude folder for this session**
- For `~/.claude/`: **Yes, and allow Claude to edit files in its ~/.claude folder for this session**

Either choice covers only the current session. A `permissions.allow` rule in a settings file is no substitute, because allow rules don't pre-approve protected-path writes.